The `id` key under `tunnel` decides whether a programmatic-access install of the MCP tunnel Helm chart (Claude Platform, research preview) creates a tunnel or attaches to one. An empty string makes the chart's setup hook create a tunnel during install:

```yaml
tunnel:
  id: ""
```

A tunnel ID, which has the form `tnl_...`, attaches the deployment to an existing tunnel that was created in the Claude Console.